# Troubleshooting: 400 errors after switching to Claude Fable 5.2 or Claude Mythos 5.2

**All Claude API requests to `claude-fable-5-2` fail with `invalid_request_error`.**
Check the data retention arrangement. Claude Fable 5.2 needs 30-day retention, and a legacy zero data retention (Legacy ZDR) arrangement doesn't allow it without Anthropic's express authorization. Turn on 30-day retention for a workspace, or talk to your Anthropic account team.

**Errors begin partway through a Claude Fable 5.2 conversation.**
Suspect the prefix check, which runs on each request. It fails if your code modified `system`, `tools` or an earlier message after the conversation started and then sent thinking blocks back. Find the code that makes the edit and remove it.

**Requests with many strict tools worked on Claude Opus 5.6 and now fail.**
Structured outputs have tighter schema complexity limits on Claude Fable 5.2, for instance 20 strict tools against 256. Bring the request under the limits. While in that configuration, look for `claude-opus-5-5` named as a fallback model and change it to a target that Claude Fable 5.2 permits.

**Computer use fails on Claude Mythos 5.2.**
Look in `tools` for the type `computer_20251124`. Amazon Bedrock is the only platform where Claude Mythos 5.2 accepts it. Elsewhere, declare `computer_toolset_20260801` and adapt the agent loop to the toolset.

**The advisor tool (beta) fails after the change from `claude-mythos-5-1` to `claude-mythos-5-2`.**
The advisor has a `model` setting separate from that of the executor, the model running the request. A Claude Mythos 5.1 or Claude Fable 5.1 advisor is rejected under a Claude Mythos 5.2 executor. Point it at `claude-mythos-5-2` or `claude-fable-5-2`.